A chief medical officer has time only for the opening of a trial forecast and wants each main driver explained well enough to repeat to colleagues. Clipped notes full of bracketed numbers would not help him.

In reports from Anthropic's Clinical Trial Forecast skill, the Summary has "What drives it" bullets, and the style guide sets their depth at 2–4 full sentences each. A bullet says what the quantity is, what evidence pins it (named trials with their numbers), and what it does to the answer (the range). Compressed clauses, parenthetical number stacks and " — " chains are forbidden there. The rule also binds the condensing step: it must not save length by turning sentences into fragments. A shortened Summary should still give him complete sentences for each driver.